"From idea to income: how I built an AI-powered murder mystery game business with Claude" is a session at Code with Claude London, with that title taken from its page address on claude.com. Its description frames the talk as a "zero to shipped" account. The first topic it names is getting Claude to produce coherent multi-character narratives with interlocking clues for the murder mystery games.